**Q: Every PR fails Claude Approvals with "Default branch policy file cannot be used". How do we merge a fix if the fix PR fails too?**

That title, like **Default branch policy file must be version 1** and **Default branch policy file is too large**, blames the root policy file on the default branch. **A policy file cannot be used** blames a directory's policy file there. The check's summary has the messages.

Fix either file in a new GitHub pull request from a branch of the same repository. Its **Policy files in this change** shows whether the new copy loads. Its check still fails, as every pull request's does, in observe mode or enforced. Where the branch requires the check, ask someone who can bypass the branch rules to merge it.